Users of a travel agency's booking assistant complain that it is slow. The developer notices that every stage waits on the model: one wait to fetch bookings, another to check exceptions, and a third to write the summary.

Regular tool calling on the Claude API works this way. In the Claude Cookbook tutorial on Programmatic Tool Calling (PTC), published November 24, 2025, the regular run with claude-sonnet-4-6 needed one response to request expenses with `get_expenses`, a separate response to check custom budgets with `get_custom_budget`, and another to give the final analysis.

PTC is the feature for this delay. Claude writes code that calls the tools programmatically within the Code Execution environment, so a round-trip through the model is not required for each tool invocation. That substantially reduces end-to-end latency when a task involves multiple tool calls. The tutorial's Python examples require Anthropic Python SDK >= 0.72.